While testing a new support line, Grace made a practice call that was recorded, and she wants that one recording gone without touching any others. She first has to see which recordings exist.

Two operations in the Zoom Contact Center API handle this. They appear under the Recordings tag in the Contact Center reference of the Zoom plugin in anthropics/knowledge-work-plugins:

```
GET    /contact_center/recordings                listRecordings
DELETE /contact_center/recordings/{recordingId}  deleteRecording
```

The GET call, `listRecordings`, lists recordings. The DELETE call, `deleteRecording`, removes a single one, chosen by the `{recordingId}` segment of the path. Grace lists first, identifies her practice call, and places its ID in the DELETE request. Both paths are relative to `https://api.zoom.us/v2`. Scope names are defined per operation, so the reference advises checking the Zoom API Hub page for each before implementing.